A startup building a code-review bot is leaving Claude Haiku 4.5 and comparing current models outside the Haiku line. The lead developer expected to trade context size against price, and wants to see what actually differs.

Claude Fable 5.2, Claude Opus 5.6 and Claude Sonnet 5.6 share a 1M-token context window, a 128K max output on the synchronous Messages API, and always-on adaptive thinking, where the model decides how much to think, steered by the effort parameter. They differ here:

| Model | Input / output per million tokens | Default effort (Claude API) | Reliable knowledge cutoff |
| :-- | :-- | :-- | :-- |
| Claude Fable 5.2 | $8 / $40 | `high` | Jun 2026 |
| Claude Opus 5.6 | $4 / $20 | `medium` | Oct 2026 |
| Claude Sonnet 5.6 | $2 / $10 | `medium` | Oct 2026 |

Context size won't separate them. Claude Sonnet 5.6 has the lowest price of the three.